**Thirty seconds after clicking Save changes:** *I set our Sign in with Claude app to RS256 in the Claude Console, tested immediately, and the ID token header still says ES256. Did the save fail?*

Probably not. The switch takes effect within 2 minutes, and until it does, an ID token might be signed with ES256 or with RS256. An ES256 value in the header's `alg` field at this point fits that window. If your code can accept both algorithms during the transition, configure it to. A library that accepts only one of them might reject a sign-in in those minutes. Test again once the 2 minutes have passed. Signing in with Claude is a Beta Service, and its behavior can change during the beta.